For a 45-minute hands-on session on Claude Managed Agents built around Minecraft, Anthropic's Code with Claude workshop materials include a demo in which Claude plays the game. Anyone picking it up should know its status: nobody maintains it, contributions are not accepted, and although security reports go to security@anthropic.com, no fixes or timelines are promised. The demo is called Agent Battle, and it sits under `agent-battle` in the `anthropics/cwc-workshops` repository.